A subagent in a Claude Managed Agents (beta) session with async tools has two ways to reach the primary thread. Its final reply waits until its turn ends, while a message can be sent sooner. A subagent can also read a script's output and then wait, giving the primary thread no reply. In that situation the server can remind it to reply, a single time, and the reminder adds a model request.